A bug-triage tool that limits Claude to a two-line summary may respond sooner and also drop the reproduction steps an engineer needed. A second hazard shows up in agents, where trimming the replies alters the steps that follow them. Lost content and a changed course are the two warnings attached to the Claude API latency levers for output tokens, which include the output shape, structured outputs and no commentary between tool calls.